A year-over-year chart that compares Claude adoption in 2026 with adoption in 2025 has no earlier year to draw from if it relies on Anthropic's analytics endpoints for Claude Enterprise. Dates before 2026 are outside the available range. The earliest day covered by the Claude Enterprise Analytics API, whose endpoints live under `https://api.anthropic.com/v1/organizations/analytics/`, is January 1, 2026.